**`file` and `github_repository` trigger a 400 on self-hosted environments**

`file` and `github_repository` resources, which Anthropic mounts into the container of a `cloud` environment, are refused by a `self_hosted` Claude Managed Agents (beta) environment. The response is a 400 with this message:

```
Environment env_... is a self-hosted environment. `resources` are not supported with self-hosted environments.
```

Delivering the content becomes your job. Send pointers to it with `sessions.create(metadata={...})`, and let your orchestrator fetch the files or clone the repository before it dispatches the work.